Enforce mode of the pull request review crew (`pr-review-crew` in anthropics/claude-quickstarts) calls for GitHub's own required approval count to be 0. That count is a single number for every pull request on the branch, and no workflow can vary it per pull request, so the crew's check does the counting instead. A low risk change with no finding proved by a test needs no approvals, medium risk or any proven finding needs one, and high risk needs two. A team that wants a person on every change leaves GitHub's count at 1.